Streaming and partner-cloud proxies can change what you see of a Claude API response, so detection of lost thinking blocks should not hinge on it. The three response signals serve as confirmation and explanation, ranked by reliability: `input_transformations` first (beta header `thinking-binding-controls-2026-08-01`), the unpublished diagnosis header `anthropic-thinking-prefix-mismatch` second, the `error`-mode 400 message third. Detection itself compares consecutive requests for edits to history that was already sent. In the preserved-thinking migration workflow, the script for this is `prefix_diff.py`.